Wei works on a very large Rust codebase. Since adding a code intelligence plugin to Claude Code, her laptop has been running short of memory, and she has been closing other applications to keep working.

The memory goes to the language server that the plugin connects to. Language servers such as `rust-analyzer` and `pyright` index the whole project, so they can use too much memory.

The remedy in Claude Code is to turn the plugin off. Inside a session, at the Claude Code prompt, Wei types the following with her plugin's name:

```text
/plugin disable <plugin>
```

With the code intelligence plugin disabled, she relies on Claude's built-in search tools instead. A Python developer whose `pyright` server uses too much memory can take the same step.